The DeepIP connector, which gives Claude access to patent and IP-legal sources, has seven search tools. Its listing in the Claude marketplace names them as follows:

```
searchAssignees
searchCaseLaw
searchGermanCaseLaw
searchNpl
searchPtabDecisions
searchStandards
standaloneSearch
```

Like every tool on this connector, they are read-only retrieval.